**`state` on a Security posture attestation: the values that mean "not in effect"**

`state` tells you whether an attestation returned by the Compliance API's Security posture endpoint applies. With `review_due`, `check_passing`, or `setting_changed`, it is not in effect, even if `attested_at` equals the `created_at` of your newest stored `attested`, `changed`, or `renewed` activity. The daily comparison rates this Expected. Act a single time for each new state, and do not wait for an Activity Feed activity first. A return to `in_force` resets the count.